**Q: To save effort, could I answer a whole batch of Claude's desktop actions with one combined result and a final screenshot?**

No. With the computer toolset (`computer_toolset_20260801`) on the Claude API, each `tool_use` call gets its own `tool_result`, and those results go in the next `user` message. Four calls mean four results. Every one of them must echo `"toolset_name": "computer"`.

The effort is smaller than it sounds, because most results are tiny. Only `screenshot` and `zoom` need an image. For a turn containing `left_click`, `type`, `left_click` and `screenshot`, you can return `OK` for the first three and attach an image only to the fourth.